Nine tools make up the toolset of a Claude marketplace plugin that estimates federal and state taxes. Two have names starting with `generate_`: `generate_tax_pdf_tool` and `generate_uuid_v5`. Another five share the `tax_` prefix, namely `tax_years`, `tax_jurisdictions`, `tax_namespace_schema`, `tax_namespaces` and `tax_simple_return`. The set is completed by `check_tax` and `calculate_tax`. All nine belong to Aiwyn Tax, the plugin formerly known as Column Tax.